**Briefing: the ClickUp connector in the Claude marketplace**

ClickUp has a listing in the Claude marketplace on claude.com. Its tagline reads "Project management & collaboration for teams & agents," and the page carries an "Add to Claude" option.

*What the listing claims.* The listing presents ClickUp as a connector, meaning a link between an AI agent and a ClickUp workspace. In its own words, the connector "enables secure, real-time interaction between AI agents like Claude and your ClickUp workspace." It also describes the purpose as AI-driven automation, achieved by connecting AI tools directly to ClickUp tasks, docs, Chat and more.

*What it exposes.* The listing names 24 tools, which are the individual operations that the connector offers. Every tool name starts with the prefix `clickup_`. Taken together, they cover these areas:

- search and the workspace hierarchy
- tasks, both singly and in bulk
- comments, file attachments and tags
- time tracking
- lists and folders

*How an agent looks around.* Three of the 24 tools serve to search and view a workspace. Searching is handled by `clickup_search`. The hierarchy of the workspace is retrieved with `clickup_get_workspace_hierarchy`, and `clickup_get_workspace_tasks` gets tasks from the workspace. The other 21 tools deal with tasks, comments, attachments, tags, time tracking, lists and folders.